A dispatcher at a ferry company is puzzled. She attached a timetable on claude.ai, changed her mind, and closed the tab without sending anything, yet the IT team's screening server has a record of the file. The developer suspects a bug in his logging.

The log is right. The company uses file checks, an Inference hooks feature in beta for Claude Enterprise that lets an organization's AI security server allow or deny uploads. A file check runs at attach time: the file's details go to the server when the member attaches it, not when the member sends the message. Those details include metadata and sensitivity labels, plus the content if **Send file content** is on.

Members should be told this directly. The developer can add a line to the staff guide saying that attaching a covered file already reports it to the company's server.